**Project tags in reports: previous value or no value**

Project tags, a beta feature managed through the Claude Admin API, don't always appear in a report as expected. A report may show the previous value or no value. If you changed the tag recently, check the report again later. Otherwise, look at these causes:

- The usage came before the tag was set.
- The usage has no project.
- The project was upgraded.